Adding shoes to a cart and checking out, without any Model Context Protocol (MCP) session, means telling each tool which cart is meant. The model includes the cart's identifier as a plain string in every `tools/call`:

```jsonc
{ "name": "add_item",
  "arguments": { "basket_id": "bsk_a1b2c3", "sku": "shoes" } }

{ "name": "checkout",
  "arguments": { "basket_id": "bsk_a1b2c3" } }
```

That value came from an earlier call, whose result carried it in `structuredContent`:

```jsonc
// → tools/call
{ "name": "create_basket", "arguments": {} }

// ← result
{ "content": [{ "type": "text", "text": "Created basket bsk_a1b2c3" }],
  "structuredContent": { "basket_id": "bsk_a1b2c3" } }
```

SEP-2567 (created 2026-03-11) calls `basket_id` an explicit state handle, and no protocol extension is involved.